A plugin marketplace's `headersHelper` command may be blocked in Claude Code v2.1.238 or later as a consequence of an organization's policy on command-sourced plugins, meaning plugins installed by running a marketplace-declared command on the user's machine. The setting responsible is the managed-only `disableCommandPluginSources`: while it blocks command sources, `headersHelper` commands are blocked along with them. A marketplace that is declared in managed settings is exempt from the `headersHelper` block.